**Q: How many tools in the Aiera plugin, and what areas?**

The Aiera plugin in the Claude marketplace, which connects to Aiera's financial data APIs, lists 18 tools. They fall into eight areas: indexes (two tools), sectors (one), events (three), equities (two), filings (two), watchlists (two), company documents (four) and Third Bridge events (two). Each tool name starts with either `find_` or `get_`, as in `find_equities` and `get_equity_summaries`. Anthropic notes on the listing that it does not control which tools developers make available and cannot verify that they won't change.